The comps-analysis skill in Anthropic's anthropics/financial-services repository, which guides Claude in building comparable company analysis spreadsheets, labels its visual conventions as optional, suggested defaults. It ranks formatting guidance in four levels. The user's explicit formatting preferences come first, formatting from any uploaded template files comes second, and company or team style guides come third. The skill's own defaults for fonts, colors and number formats rank last and apply only if no other guidance is provided.